**Q: MCP only works over stdin/stdout, right? So the client and server can't talk over a network?**

That's a misconception. Standard input/output, with both pieces on one machine, is the most common way to run a Model Context Protocol (MCP) client and server, but MCP is not limited to it. Clients and servers can also connect over:

- HTTP
- WebSockets
- various other network protocols

As an example, the MCP client inside your application's server can hold a two-way conversation with a GitHub MCP server over WebSockets. The exchange still uses MCP's standardized message types, such as `CallToolRequest` and `CallToolResult`, because those messages work the same regardless of the transport that carries them.